**Q: Does it matter who's driving when Claude is used on a legal matter? I figured the output is the same whether an attorney runs it or a client does.**

It matters, according to Anthropic's June 2026 guidance on Claude for legal work, which is not legal advice. Privilege and work-product protection are stronger when a lawyer visibly directs the work, so that Claude's output serves as the attorney's draft and does not stand in for legal advice.

Attorney direction addresses a second issue too. Unauthorized-practice concerns are surfacing where people use AI tools in place of a lawyer instead of under one, and keeping a lawyer in charge keeps AI use clear of them. Anthropic suggests planning how a lawyer stays in the loop, verifying output against primary sources, and documenting AI use.